**MCP servers**

An MCP server, in the Model Context Protocol, is a program that exposes specific capabilities to AI applications through standardized protocol interfaces. Several kinds are common. A file system server provides document access, a database server handles data queries, and a GitHub server covers code management. Slack servers support team communication, while calendar servers deal with scheduling.